**Q: Claude Cowork gave me a draft that's mostly there, but a few parts are off. My instinct is to scrap it and write a better prompt from zero. Is that the smart move?**

Usually not. Anthropic's Claude Cowork Product Guide recommends iterating in place rather than starting over. If the first draft is 80% right, tell Claude Cowork what to change. The guide gives two reasons: Claude Cowork remembers the conversation, and it edits faster than it regenerates from scratch. In practice, that means staying in the same conversation and naming the specific fixes, such as shortening the background or moving the recommendation to the top, while the parts that already work stay as they are.